To learn who created a session, a wrapper script on a Claude Code self-hosted runner (public beta, Team and Enterprise plans) can look at the `act` claim of the session JWT, which carries an email if the creating surface recorded one. This JWT starts with `sk-ant-cc-`. Wrappers get only the initial token, because refreshed ones go to the child process over stdin. A self-hosted Agent Proxy changes the value to a proxy-only token, except for runners that register directly. The runner passes the token as `CLAUDE_CODE_SESSION_ACCESS_TOKEN`.